**The `source` field of an RBAC Role**

`source` is the field of an RBAC Role object that states whether the role is built-in or custom. It appears on each role returned by the Claude API endpoint `GET /v1/organizations/rbac_roles`, which only Claude Enterprise organizations can use. The field is an object with a `type`:

```json
{"type": "built_in"}
```

```json
{"type": "custom"}
```

More values of `type` may be added, so a role that is not `built_in` must not be assumed to be `custom`.